**Preserved thinking on Claude Opus 5.5: opt-in for Messages, automatic for Managed Agents?**

It's automatic in both. On any model that has preserved thinking, Claude Opus 5.5 included, the feature is always on in the Messages API and always on in Managed Agents. Preserved thinking is the mechanism that determines which thinking blocks from earlier turns the model can use when they're sent back.

For Messages API code, this means sending assistant turns back exactly as the API returned them. Usable blocks stay in context and are billed as input. A block is also tied to the `system` prompt, `tools`, and messages that came before it, so changing any of those makes it fail the prefix check, and the request can get a 400 error.